Secondhand bookshop staff want to ask Claude whether a title is on the shelves, and the shop's stock system is Java. The developer wonders where to explain, in words, what the lookup does and what its argument means.

The tool runner in the Claude API's Java SDK (beta) runs tools when Claude calls them. Each tool is a `BetaRunnableTool`, a pairing of an input class and a function executed on the call. The explanations are annotations on the class: `@JsonClassDescription` supplies the tool description, and `@JsonPropertyDescription` on each public field supplies that parameter's description.

```java
@JsonClassDescription("Check whether a book is in stock")
static class CheckStock {
    @JsonPropertyDescription("The book's title")
    public String title;
}

BetaRunnableTool checkStock = BetaRunnableTool.of(
    CheckStock.class,
    input -> BetaToolResultBlockParam.Content.ofString("In stock: " + input.title));
```

Both annotations are imported from `com.fasterxml.jackson.annotation`, and `BetaRunnableTool` from `com.anthropic.helpers`.